**The inspect layer in MCP progressive discovery**

The inspect layer is the second layer of the catalog, inspect, execute approach to progressive discovery in Model Context Protocol (MCP) hosts. Once the model identifies a candidate tool, it fetches the full definition (input schema, output schema, documentation) for that tool only.

```typescript
get_tool_details({ name: "salesforce_updateRecord" });
```

In this example the call returns the complete schema for the single tool `salesforce_updateRecord`, as an object with `name`, `description` and `inputSchema` fields.